**How `url`, `github`, and `git` entries match in `strictKnownMarketplaces`**

`strictKnownMarketplaces`, the Claude Code managed allowlist of plugin marketplace sources, compares different fields for different entry types. A `url` entry is compared on its `url` value alone, and `headers` play no part. A `github` or `git` entry is stricter: the `repo` (or `url`), the `ref`, and the `path` must each match, or be absent from both the entry and the source. As a result, this entry does not admit the same repository added with `ref: "main"`:

```json
{ "source": "github", "repo": "your-org/approved-plugins" }
```